**My tracing dashboard has been empty since we deployed self-hosted Claude Managed Agents last week. Sessions are running fine. Is something broken?**

Probably not. An empty dashboard is what you get before anyone enables telemetry, because the self-hosted server records neither traces nor metrics on its own. You switch them on with the standard OpenTelemetry environment variables. Once they're on, the server sends them only to the destinations that those variables name, so check that the variables point at the backend behind your dashboard.

If your monitoring is built around Prometheus, there's a second route for metrics: the server can expose them on a Prometheus endpoint, which is also off by default.